**Our agent framework appends a text reminder to every user turn. Is that a problem when we answer tool calls made from Claude's code execution?**

Yes, on those particular turns. With programmatic tool calling on the Claude API, where a script that Claude wrote calls your tools from a code execution container (`code_execution_20260120` or later), the user message answering pending programmatic calls can hold `tool_result` blocks and nothing else. Your framework has to skip its text block for that message. A valid message looks like this:

```json
{
  "role": "user",
  "content": [
    {
      "type": "tool_result",
      "tool_use_id": "toolu_def456",
      "content": "[{\"customer_id\": \"C1\", \"revenue\": 45000}]"
    }
  ]
}
```

You can spot these turns by the pending `tool_use` block's `caller`, which names a code execution version instead of `direct`.